So that research results can be reproduced and defended, one Anthropic application keeps track of the provenance, or origin, of every artifact. The same application covers the parts of research that happen digitally, from reviewing the literature and designing experiments through analyzing data, generating figures and producing writeups. This is Claude Science, which Anthropic's product guide describes as the Claude surface built for scientists.